**Plugin downloads failing behind a proxy**

A proxy that rejects CONNECT requests can break downloads of Claude Code plugins and plugin marketplaces from version 2.1.325 onward, released November 13, 2026. That release switched these downloads to a CONNECT tunnel in one specific setup, which is worth checking first: the case where no proxy is configured other than `ALL_PROXY`.